An advisor model adds latency through the consultations themselves. When the executor, the model doing the task, consults the advisor, that call sits on the task's critical path, and a task picks up about one or two such extra frontier-model calls. Anthropic's internal agentic-coding benchmark counted them. The Claude Opus 5.5 executor with a Claude Fable 5.1 advisor requested 1.39 consultations per attempt and received 1.35. The August 2026 pairing, which used a Claude Opus 5 executor, averaged about two per attempt.